# Line by line: listing the administrators of a Claude Enterprise organization in Python

Before scheduling bulk role changes, an operator wants to know which members the Admin API will refuse to touch. This Python SDK script prints them.

```python
import anthropic

ADMIN_ROLES = {"owner", "membership_admin", "primary_owner"}

client = anthropic.Anthropic()

for user in client.organization.users.list(limit=20):
    if user.role in ADMIN_ROLES:
        print(f"{user.id}: {user.email} ({user.role})")
```

**`ADMIN_ROLES`.** These are the administrative roles. An `owner` is an organization owner, a `membership_admin` can manage the organization's members, and `primary_owner` is held by exactly one person. They are assigned in claude.ai organization settings, and their holders cannot be modified or removed through the API.

**`anthropic.Anthropic()`.** No arguments appear because the Admin API key is set in the `ANTHROPIC_API_KEY` environment variable. Every user-management request must carry the `anthropic-version` header, and the SDK attaches it together with the key. The `ant` CLI does the same.

**`client.organization.users.list(limit=20)`.** Members arrive newest first, and the loop continues through later pages. The call needs a key with `read:members`.

**`user.role in ADMIN_ROLES`.** A simple membership test works because a member has a single role. The two values that fail the test are `user`, a standard member, and `managed`.

**The `print` line.** It uses three fields of the member record. An `id` looks like `user_01AbCdEfGhIjKlMnOpQrSt`. The underlying JSON also includes `type` (set to `"user"`), `name`, and `added_at`, a timestamp in the style of `2026-06-12T09:14:03Z`.

A complete run prints exactly one `primary_owner` line. The printed IDs form the skip list for the bulk job.